**Q: I heard batch jobs can return 300k tokens. Which Claude models get that, and does Mythos 5.2?**

The larger limit is a beta feature of the Message Batches API, turned on with the `output-300k-2026-03-24` beta header. With it, these models support up to 300k output tokens:

- Claude Opus 5.5, Claude Opus 5, Claude Opus 4.8, Claude Opus 4.7 and Claude Opus 4.6
- Claude Sonnet 5.5, Claude Sonnet 5 and Claude Sonnet 4.6
- Claude Haiku 5.5

Claude Mythos 5.2 is not among those models. Its stated max output is 128K tokens, the synchronous Messages API limit. For a 300k-token response, choose one of the models above and submit a batch with the header.